Years ago, Lucia released a small library under an open license that she likes. Now she wants to donate part of it to the Model Context Protocol (MCP) project and wonders whether it can come in on those terms.

The default answer is that code and specification contributions to MCP must be made under the Apache License, Version 2.0, which the project calls the "Project License". The same license covers the outbound direction: the code and specifications that MCP makes available are released under it too. Its text is at https://www.apache.org/licenses/LICENSE-2.0.

Lucia has one other route. The Core Maintainers, who drive the project's overall direction, may approve an alternative open license or licenses for inbound or outbound contributions. They do so on an exception basis, so she needs their approval if she wants to contribute under her existing license.